Drafting tiered lesson materials without consulting an available standards graph counts as a critical failure under the rules of `k12-lesson-differentiation`, a skill in the GitHub repository anthropics/k12-teacher-skills that adapts lessons into below, at and above proficiency-level versions. The graph in question is the Learning Commons Knowledge Graph, reached through a Claude connector. If that connector is connected, Claude is instructed to call it first and draft afterward. The Mathematics instructions repeat the warning in the words "Not calling when connected is a critical failure."